# FAQ for platform teams: where computer use runs and on which Claude models

**Does our cloud choice limit access to the computer use tool?**
Computer use, Claude's screenshot, mouse and keyboard control of a desktop, is stable on all of its listed platforms. They are Microsoft Foundry, Claude Platform on AWS, Amazon Bedrock, Amazon Bedrock (bedrock-runtime), the Claude API, and Claude Models on Google Cloud, whether Anthropic managed or Google managed.

**Are the Sonnet and Haiku families included?**
Yes. Sonnet support covers `claude-sonnet-4-6`, `claude-sonnet-5`, `claude-sonnet-5-5` and `claude-sonnet-5-6`. Haiku support covers `claude-haiku-4-5-20251001` and `claude-haiku-5-5`.

**Which Opus, Fable and Mythos models qualify?**
- Opus: `claude-opus-4-5-20251101`, `claude-opus-4-6`, `claude-opus-4-7`, `claude-opus-4-8`, `claude-opus-5`, `claude-opus-5-5`, `claude-opus-5-6`
- Fable: `claude-fable-5`, `claude-fable-5-1`, `claude-fable-5-2`
- Mythos: `claude-mythos-5`, `claude-mythos-5-1`, `claude-mythos-5-2`

**If a model is supported, can we send it any version of the tool?**
No. Support means that at least one tool version works. Some models take nothing but the current toolset, `computer_toolset_20260801`, and return a 400 error for earlier versions; Claude Opus 5.5 on the Claude API is one of them. Four models sit at the other end. Claude Opus 4.5, Claude Opus 4.6, Claude Opus 4.7 and Claude Sonnet 4.6 are limited to `computer_20251124`, and requests that use that version require a beta header.

**Can one shared tool definition serve both Claude Sonnet 4.6 and Claude Opus 5.5 on the Claude API?**
It cannot, because the only version each one accepts is different. A shared client library for those two models has to pick the tool version according to the model.